To have Claude follow an organization-wide convention in every channel of a Slack workspace, ask it to save the convention from a public channel. Asking in a private channel won't spread it, because everything Claude Tag saves in a private channel stays in the notes for that one channel. The shared layer, readable from public and private channels alike but writable only from public ones, is called workspace notes.